Advice from an aquarium shop's tank-care assistant covers the first few fish species correctly and ignores compatibility notes written further down the same file. That file is mentioned only inside `freshwater.md`, which the main instructions link to.

The assistant is built on an Agent Skill, where `SKILL.md` is the overview and other files hold detail that Claude loads as needed. When Claude reaches a file by way of another referenced file, it might preview it with a command such as `head -100` instead of reading all of it, and so work from incomplete information.

The fix is to keep references one level deep, with every reference file linked directly from `SKILL.md`:

```markdown
**Freshwater care**: See [freshwater.md](freshwater.md)
**Species compatibility**: See [compatibility.md](compatibility.md)
```

A direct link is how an author ensures that Claude reads the complete compatibility file when a customer's question needs it.